Thinking blocks from Claude Sonnet 5.5 worked only in the account that produced them or in an account linked to it, as announced on September 28, 2026. The API enforced this without an error. When any other account sent such a block, the API dropped it before the model saw it, and the request succeeded. Thinking blocks from earlier models were outside the restriction.